**Are screenshots the only thing that adds up?**

*To save money I plan to have Claude read pages as text and skip screenshots. That makes the tool results free, doesn't it?*

It doesn't. On top of the roughly 6,600-token definition overhead of Claude's browser use tool (`browser_toolset_20260801`), both kinds of tool result consume tokens. Images are one kind: each screenshot or zoom image that your application returns is billed as image input. Text is the other: accessibility trees, page text, and console or network entries all count when you return them to Claude. Avoiding screenshots removes the image charge for those calls, but the text you send in their place still uses tokens, so budget for both.